Four cost lines can shrink to two. Start with $864 and $300 from two claude.ai projects whose `cost_code` is `CC-4410`, $150 from a project with no `cost_code` value, and $500 of usage that belongs to no project. The first pair sums to $1,164 under `CC-4410`, and the second pair sums to $650 under `null`. A Claude Enterprise organization gets this merged view by grouping a Usage and Cost Analytics API report by the project tag alone, without the project. The feature is in beta.